An evaluation pipeline scores a Claude prompt through automated testing, and the developer then iterates on the prompt based on that objective data. The approach has a tradeoff. It takes more work and more cost upfront than testing once or testing a few times, and in return it gives much more confidence in the prompt's reliability.